Before letting Claude work in a shell, a team should know how much code falls to it. Everything apart from choosing the command is application work: the application owns the shell process, enforces the timeout and performs the safety checks. The smallest version starts by opening a bash session that persists across calls, then handles the tool calls found in Claude's responses, sends each result back, and finishes by adding safety measures. These four steps make up the minimal implementation of the bash tool on the Claude API, whose current version is `bash_20250124`.